**A few of our Owners have been adding lines to Claude's organization instructions over time, and I think some of them clash now. Will Claude just pick one?**

Don't rely on that. If your organization instructions contradict each other, Claude may not follow either one reliably. These are the custom instructions that Owners and Primary Owners on Claude Team and Enterprise plans set for everyone in chat, Claude Cowork, and Claude Code, and they need to make sense together. Read through the full text as a whole and resolve any lines that pull in opposite directions.

Make that review a regular habit too. As your organization's needs change, check that each instruction is still relevant. Removing outdated ones keeps Claude's responses focused.